**Exercises with solutions: calling the EFS storage Admin API from Go**

These exercises concern customer-owned storage on Amazon S3, part of Enterprise Frontier Safeguards (EFS, beta), called through Anthropic's Go SDK.

**Exercise 1.** A build machine exports `ANTHROPIC_API_KEY` for other jobs. You add `ANTHROPIC_AUTH_TOKEN`, holding an `org:admin` access token, and run your Go program. Which credential is sent?

*Solution.* The API key wins whenever both variables are set. The Python, TypeScript and C# SDKs and the `ant` CLI behave the same way. Storage requests need the access token, so run `unset ANTHROPIC_API_KEY` for this job.

**Exercise 2.** The program registers a bucket and works with an External Storage. A teammate describes that object as "our bucket." Correct the description.

*Solution.* An External Storage is the record that Anthropic keeps of the bucket. The bucket itself sits in your cloud account, and the Admin API lets you register it, check it and attach it.

**Exercise 3.** Which headers must the program add to an External Storage request?

*Solution.* None of the three. The SDK supplies the credential, `anthropic-version` and `anthropic-beta: efs-2026-10-01`. A workspace request that sets `inference_data_privacy` is different: the SDK still sends the first two, but you pass `efs-2026-10-01` yourself.

**Exercise 4.** A call fails because the API refused it. Where do you look for the reason?

*Solution.* The error that the SDK call fails with contains the complete response body in its text. Search that text for `error.details.error_code`. Had you used the `ant` CLI, the same body would have been printed in full.